Every deploy restarts Omar's Python worker, and the process that was listening for his agent's tool requests disappears along with it. His workaround so far is to deploy only when nothing is running.

Omar's worker uses the streaming pattern for Claude Managed Agents. It opens `client.beta.sessions.events.stream(session_id=session.id)`, watches for `agent.custom_tool_use` events, and answers each custom tool call (a tool whose code runs in his own application) when the session goes idle with a stop reason of `requires_action`. Such a loop is great for development, but it does not survive a restart.

For production, the Claude Cookbook's MongoDB Atlas example says to register a webhook for `session.status_idled` instead. The names differ slightly: the streamed event in the loop is `session.status_idle`, and the webhook to register is `session.status_idled`.